Zero and `null` mean different things in a Claude workspace rate limit update. Sending `0` stores an override of zero, because any integer from zero upward counts as the workspace's own limit for that limiter type. Sending `null` removes the override and puts the organization's limit back in force through inheritance. Both go in the `value` field of a `{type, value}` entry in the `limits` array posted to `/v1/organizations/workspaces/{workspace_id}/rate_limits/{rate_limit_id}`. That Rate Limits API call needs Admin API credentials and is unavailable on Claude Platform on AWS.